**Claude API telemetry destination: exactly which URL do traces get posted to?**

That depends on `traces.endpoint_url`. The destination's top-level `endpoint_url` is the base URL of your collector's OTLP/HTTP endpoint, and the Claude API returns it exactly as you registered it.

When `traces.endpoint_url` is `null`, the API appends `/v1/traces` to the base URL. A base of `https://gateway.example.com` therefore receives traces at `https://gateway.example.com/v1/traces`.

When `traces.endpoint_url` is set, the API posts to that full URL as given and appends nothing. This suits a collector that takes traces on a path other than `/v1/traces`. The URL must share the scheme, host and port of `endpoint_url`:

```json
{
  "endpoint_url": "https://gateway.example.com",
  "workspaces": { "type": "all" },
  "traces": { "endpoint_url": "https://gateway.example.com/ingest/traces" }
}
```